**When Claude asks the user to pick an MCP, and when it skips the question**

If no earlier phase has revealed the user's tool, the instruction to Claude is to search the MCP directory by calling `search_mcp_registry` with the mapped category keywords, present every result, and ask which the user uses. A tool identified earlier makes that question unnecessary: Claude then looks up that one tool to obtain its `url` and moves directly to the step of connecting it if needed. Both paths belong to the MCP workflow of the cowork-plugin-customizer skill in Anthropic's cowork-plugin-management plugin.